A 400 error usually sends the developer of a sports-ticket resale app hunting for a typo in her payload. This one reads "the response could not be completed to match the schema." The app calls Claude on Amazon Bedrock with JSON outputs, the structured outputs mode that makes a reply follow a schema.

On the Claude API, models later than Claude 5.5 can report a mismatch as a 200 response with the stop reason `schema_enforcement_failed`. Amazon Bedrock reports it as an error instead. A non-streaming request returns a 400, and for JSON outputs the error carries the wording she saw. A streaming request ends with an error, and that error might not give the reason.

Her handling therefore belongs in the error path on Bedrock, since a check of `stop_reason` alone wouldn't catch this case there.